**Q: Our nightly exports don't always arrive. I'm guessing the Claude for Manufacturing morning report just errors out on those days?**

A: It is written to do the opposite. If last night's export did not land, the morning-report run still completes and says so at the top of the report. The plugin's scheduling document puts the rule this way: "A missing export is a finding, not an exception."

Its reasoning is about the reader. To a supervisor at 6am, silence, stale data and a crashed run all read the same way, as nothing to look at. So the run reports gaps rather than failing on them.